**Q: A friend told me Claude usage credits never expire. Still true?**

It depends on when you bought them. Usage credits, the purchased balance that lets Pro, Max, and Ultra subscribers continue past their plan limits, don't expire if purchased before December 7, 2026. Credits purchased on or after December 7, 2026 generally expire 12 months after the purchase date. The 12-month rule covers one-time purchases, usage bundles, and auto-reload purchases alike, and any unused credits are removed from your balance when they expire. Expiration dates may vary in certain countries, and Anthropic's Consumer Credit Terms have more information on that.